Fatima teaches secondary-school history and writes small Ruby programs on weekends. She wants Claude to suggest quiz questions, and her first draft simply places her request as a bare string after `messages:`. A colleague reading over her shoulder tells her the shape looks wrong.

The colleague is right. In the Anthropic SDK for Ruby, the `messages` argument of `messages.create` takes an array of hashes. Each hash has a `role` key, which says who is speaking, and a `content` key, which holds what is said. A single request is still wrapped in an array:

```ruby
require "bundler/setup"
require "anthropic"

anthropic = Anthropic::Client.new

message = anthropic.messages.create(
  max_tokens: 1024,
  messages: [{role: "user", content: "Hello, Claude"}],
  model: Anthropic::Model::CLAUDE_OPUS_5_6
)
```

Fatima keeps `role: "user"` and replaces the `content` text with her quiz request.